**MCP tunnels: supported products and management**

MCP tunnels, Anthropic's way of connecting to Model Context Protocol (MCP) servers inside a private network, are supported in two places: Claude Managed Agents and the Messages API. Management is handled by organization admins, who work from workspace settings within the Claude Console. The feature was in research preview, with access by request, when Anthropic announced it on May 19, 2026.